`diagnostics: null` paired with a low or zero `usage.cache_read_input_tokens` has a specific meaning in Claude's cache diagnostics, which compares consecutive Messages API requests. On a turn that passed a real `previous_message_id`, this pairing says the two requests match, yet no cache entry existed to read. Two causes account for it: the entry had expired, or the prompt is shorter than the minimum cacheable length required for prompt caching.